On a screen share, two developers of a karaoke lyrics app open the same Claude Console page and see different things. One has a list where Google Cloud KMS keys can be added, and the other has no such list.

The dropdown menu at the top of the Data retention page explains this. Customer-managed encryption keys (CMEK) on Claude Platform are managed on that page, in the **Encryption keys** section at `https://platform.claude.com/data-controls/retention#encryption-keys`. When the section doesn't show, picking **Organization** in the dropdown is the fix.

The same menu matters again later. Once the key has been added and verified, attaching it begins with choosing the target workspace from the dropdown at the top of the Data retention page, after which the key is selected under **Encryption key**. They should check the workspace name carefully, since an attached key can't be removed or replaced.